**Objecting, erasing, correcting: where Anthropic explains these rights**

Objecting to the processing of one's personal data, asking for its erasure and asking for its correction are among the rights that individuals hold under laws like the GDPR and UK GDPR. They are relevant to personal data that may be in the material used to train Claude, although a lawful reason can lead Anthropic to turn a request down. Anyone who wants a fuller account of these rights from Anthropic should read the document called the Non-User Privacy Policy.